The owner of a security scan project notices a new person on it whom she never invited, and asks how anyone else had the right to add them. The Compliance API feed, `GET /v1/compliance/activities`, explains it in the `claude_code_security_scan_project_member_updated` activity, which logs access changes on Claude Code Security scan projects. The optional `access_via` field shows how the actor was authorized. `"owner"` means the scan project's owner, and `"member"` means an individually added member. `"organization_share"` means the project is shared with the actor's organization. `"organization_admin"` marks an administrator of the organization's security scanning. `"organization_capability"` points to one of the organization's all-projects capabilities, such as "Manage all projects", which apply to every project in their workspace. The remaining value is `"unspecified"`.